**I assumed the marketing people at Miro mostly use Claude Cowork to crank out drafts faster. Did it turn out that way?**

Only partly. Kate Hostetler, Senior Product Marketing Manager at Miro, told Anthropic that she had expected "an output machine" that would produce drafts, dashboards and briefs faster, and she said Claude Cowork does all of that. What surprised her was "how much of the real use is thinking, not producing." She started talking through half-formed problems with Cowork and having it pressure-test her logic, flag what she was missing, and push back instead of just agreeing. The speed at which Cowork spread at Miro did not surprise her; where the value turned up did.